# How to stop using a machine that Claude Desktop created from a command

In Claude Desktop, an `sshHostCommands` entry runs an organization's tool to create a remote machine for Claude Code SSH sessions. Desktop can later connect to such a machine by itself, even when nobody is at the computer. If the tool deletes the machine and hands its host name to a new one, a message that the user sent while the host was unreachable can be delivered to the new machine. Each user should therefore complete these steps before the machine is deleted.

1. **Archive the sessions.** In the sidebar, find each session whose details panel shows the machine's host, and archive it. Don't restore these sessions afterward.
2. **Deal with the entry's own connection.** Desktop keeps the newest machine that an entry created as that entry's SSH connection. If the machine being retired is the newest, either create another machine or remove the `sshHostCommands` entry. When an administrator deployed the entry, ask that administrator to remove it.
3. **Remove leftover connections.** Delete any SSH connection to the machine that remains in Desktop, or remove that connection's entry from `sshConfigs`, the settings key that holds saved SSH connections.
4. **Restart.** Quit Desktop and reopen it. This closes its connection to the machine.

Removing the entry doesn't replace step 1. After an `sshHostCommands` entry is removed, or its `id` is changed, the sessions on its machines still exist, and Desktop can still connect to those machines. Archiving is something every user has to do for their own sessions.

Desktop doesn't delete the machine at any point in this procedure. Someone deletes it with the organization's tool once users are finished.